**Tuning only the byte-level watchdog in Claude Code**

Detecting a silent connection in under 5 minutes isn't possible with `CLAUDE_STREAM_IDLE_TIMEOUT_MS`, which covers both of Claude Code's streaming watchdogs and raises smaller values to 5 minutes. To change how long Claude Code waits for bytes on the wire while leaving the event-level watchdog (no parsed events) as it is, use `CLAUDE_BYTE_STREAM_IDLE_TIMEOUT_MS`. Its floor is 10 seconds and its ceiling is 30 minutes, and values outside that range are clamped. With both variables set as below, the byte-level watchdog uses 30 seconds and the event-level watchdog uses 10 minutes.

```bash
export CLAUDE_STREAM_IDLE_TIMEOUT_MS=600000
export CLAUDE_BYTE_STREAM_IDLE_TIMEOUT_MS=30000
```